"Do I have to drop the SDK and build this request by hand?" asks the developer of a PHP greeting-card writer, who needs to send Claude a field that isn't documented. The answer is no. The Anthropic PHP SDK can send undocumented parameters to any endpoint.

Three options under `RequestOptions::with()` carry them, passed as `requestOptions:` on the call: `extraQueryParams` for the query string, `extraBodyParams` for the body and `extraHeaders` for headers. Each is an associative array.

```php
use Anthropic\RequestOptions;

$message = $client->messages->create(
    maxTokens: 1024,
    messages: [['role' => 'user', 'content' => 'Write a birthday verse.']],
    model: 'claude-opus-5-6',
    requestOptions: RequestOptions::with(
        extraQueryParams: ['my_query_parameter' => 'value'],
        extraBodyParams: ['my_body_parameter' => 'value'],
        extraHeaders: ['my-header' => 'value'],
    ),
);
```

Keys follow the API's spelling, such as `max_tokens`, not the named argument's `maxTokens`. A body key or header that matches a documented parameter replaces it, apart from some headers. The SDK also lets the code read undocumented response properties.